To help R&D (research and development) teams see the context that lies behind their development metrics, LaunchNotes brings together information from GitHub, Jira, and Linear and has Claude analyze it. The product that does this is Graph, a developer productivity solution for engineering teams that uses Claude in Amazon Bedrock, as described in Anthropic's case study on LaunchNotes.